**We're moving our Claude Approvals policy from observe mode to enforced, with a pile of pull requests already open. Anything to do before people start adding them to the merge queue?**

Rerun the **Claude Approvals** check on each open pull request that was only observed, and do it before that pull request is queued. Such a pull request still carries the neutral check it got in observe mode, when the policy wasn't being enforced, and GitHub counts neutral as passing. Claude Approvals also doesn't evaluate the commits that a GitHub merge queue creates. A pull request that goes into the queue ahead of the rerun can therefore merge without meeting your policy. The order is: start enforcing, rerun the check on the pull request, then queue it.